**Handoff sheet: Claude button values for a mobile team**

The web team ships a "Link your Claude organization" button for Linked billing, part of Claude Platform OAuth. That service is a prerelease Beta Service that can change and might not be suitable for production use. The mobile app draws its button without HTML, so it can't reuse the CSS. It must still match the web button's colors and sizes, which are listed here.

| Value | Light | Dark |
| --- | --- | --- |
| Background | `#FFFFFF` | `#141413` |
| Words | `#141413` | `#FAF9F5` |
| Background on hover | `#F5F4ED` | `#262624` |
| Border | `#87867F` | `#73726C` |
| Logo | `#D97757` | `#D97757` |

The value `#141413` appears twice with different jobs: it colors the words on the light button and the background on the dark one. The logo is the only row that is identical in both columns.

The default measurements are these:

- The button is 40 pixels high, with an 8-pixel corner radius and a 1-pixel solid border.
- Padding is 8 pixels above and below and 12 pixels on each side.
- The logo measures 20 by 20 pixels, and 10 pixels separate it from the words.

On the web, those numbers describe the default 14-pixel font size on a page with a 16-pixel root font size. If the app needs another size, scale the measurements together with the font size. The border and the focus outline are the exceptions and keep their size.

The artwork for a button built without HTML is the file `claude-logo.svg`. Hide that image from screen readers. The web markup does so with `aria-hidden="true"` on its `<svg>`, and the reason carries over to the app: the button's words already name it.